**Will retrying with the same organization work?**

*First week on linked billing. A customer's redirect had `error=access_denied` and `the request cannot be approved for this organization`. Should they just try the same thing again?*

They need to change their selection. In Claude Platform OAuth linked billing (beta), this `error_description` means that the Claude organization the person selected can't approve your app. Ask them to select another organization, and send them to approve with a new pushed authorization request. This text is more specific than the other description that comes with `access_denied`, `the user declined the request`, which several causes share and which can't tell you which one happened.